`client.beta.sessions.events.send()` is the TypeScript SDK call that delivers tool confirmations in Claude Managed Agents, and every pending tool-use event with `evaluated_permission === 'ask'` needs one `user.tool_confirmation` of its own. With `pending` as the developer's list of such events and `approve()` as the developer's decision function:

```ts
for (const event of pending) {
  await client.beta.sessions.events.send(session.id, {
    events: [{
      type: 'user.tool_confirmation',
      tool_use_id: event.id,
      result: (await approve(event)) ? 'allow' : 'deny',
    }],
  })
}
```

Allowing a custom tool's call does not execute it; the client still runs that tool.